# Troubleshooting: no MCP elements appear in Claude for Desktop

**Symptom.** You wrote a Python Model Context Protocol (MCP) server that runs with `uv`, but Claude for Desktop shows no MCP interface.

**Background.** The app displays its MCP UI elements only when at least one server is properly configured. Servers are listed under the `mcpServers` key of `claude_desktop_config.json`. Check each item below.

**Is the app current?** An existing installation should be updated to the latest version, and the installer is at https://claude.ai/download.

**Did you edit the right file?** On macOS it lives at `~/Library/Application Support/Claude/claude_desktop_config.json`, and on Linux at `~/.config/Claude/claude_desktop_config.json`. Windows users reach it from PowerShell as `$env:AppData\Claude\claude_desktop_config.json`. When no such file exists, create it yourself.

**Is `"command": "uv"` enough?** The `command` field may need the full path to the `uv` executable. Run `which uv` on macOS or Linux, or `where.exe uv` on Windows, and put the result in that field.

**Is the server path absolute?** The path to your server has to be an absolute one. From inside the project folder, `pwd` prints it on macOS and Linux, and `cd` prints it in Windows Command Prompt.

**Are the Windows separators correct?** Inside the JSON, write double backslashes or forward slashes:

```json
"C:\\ABSOLUTE\\PATH\\TO\\PARENT\\FOLDER\\weather"
```

**Did you restart?** After adding the server, save the configuration file and restart Claude for Desktop.